A display hook that accumulates `delta` text for each assistant message ends up with identical text whether Claude Code runs interactively or not. What differs is the delivery. Interactive sessions send batches of lines as the message streams. Non-interactive runs, among them `claude -p` and Agent SDK queries, make one call after the message is finished, with the full text in `delta`, `index` at `0`, and `final` set to `true`. The hook event in both cases is `MessageDisplay`.